**Q: Checking my reading of the Anthropic Python SDK's compatibility policy: if a change only shows up in a type checker, it isn't considered breaking?**

That reading is right. The CLAUDE.md in the anthropic-sdk-python repository states the principle as "Runtime behaviour is the contract." A change that only a type checker notices isn't breaking.

The principle also applies in the other direction. A subtle change in what the code does at runtime is breaking, even when every signature stays the same. When you assess a patch, ask whether the code now does something different when it runs, since unchanged signatures don't show that the patch is compatible.